`stdout`, `stderr`, `return_code`, and `content` are the four data fields of a `bash_code_execution_result`, the object that the Claude API's code execution tool returns after Claude runs a shell command through `bash_code_execution`. For the input `{"command": "ls -la | head -5"}`, `stdout` holds the directory listing, `stderr` is an empty string, and `return_code` is 0, meaning success. The `content` list is `[]` because this command left no files in `$OUTPUT_DIR`, the directory from which files are captured.